The `slab/` path in a platform's bucket is where to verify that Enterprise Frontier Safeguards (EFS) storage works on Claude Models on Google Cloud (Google managed). EFS, in beta, stores retained prompts and responses in that Cloud Storage bucket. Make the first request a test, and look for a new file under `slab/` within a few minutes. Send real traffic only after this check.

```bash
gcloud storage ls --long --recursive gs://YOUR_BUCKET_US/slab/
```